**Who removes old transcripts from external storage**

Mirrored transcripts stay in your backend until something on your side removes them, because the Claude Agent SDK performs no deletion there by itself. To limit how long they live, configure the expiry or lifecycle feature of the storage system, or schedule a cleanup job, guided by the compliance requirements that apply to you. This duty falls on the adapter you supply to the SDK for transcript mirroring, the `SessionStore`.